"Size the market" is the second part of Step 5 (Industry Analysis) in Task 1 (Company Research) of the initiating-coverage skill, found in Anthropic's financial-services repository on GitHub. It tells Claude to establish four measures for the industry of the company being researched: the total addressable market (TAM), the serviceable addressable market (SAM), the serviceable obtainable market (SOM), and the current penetration rate.